Claude Code keys such as `permissions.deny` or `allowedProviders` can sit correctly in a computer's `managed-settings.json` file and still have no effect on Cowork (local mode) in Claude Desktop. That happens when Claude Code runs inside Cowork's virtual machine, where the computer's managed settings go unread; only `cleanupPeriodDays` keeps working. The cause is `requireCoworkFullVmSandbox` set to `true` in the Claude Desktop policy, so omit that key if Cowork depends on those settings.